**Reading metadata, bytes or an export from Google Drive**

A 10 MB cap applies when a Google Workspace file is exported to another format through the Google Drive API v3, and the caller must supply `mimeType`. That job belongs to `GET /files/{fileId}/export`. Binary content is fetched differently, by appending a query string to the file's own path:

```
GET /files/{fileId}?alt=media
```

Without that suffix, the result is metadata, and the available parameters are `fields`, `supportsAllDrives` and `acknowledgeAbuse`. The google-drive-api skill's reference in claude-tag-plugins lists this call as `GET /files/{fileId}`.